**Q: Claude asked me about a proxy and about saving the holdings in one message. I answered the proxy part and forgot the save. What happens to my review?**

The portfolio-rebalance-review skill in Anthropic's Claude for Financial Advisors plugin handles a reply that passes over the save exactly like a no, because asking again would be a second request. Without agreement, nothing is saved to the analytics platform and the analytics don't run. The skill tells Claude to carry on with everything that needs no saved portfolio: the drift analysis, the model reads and mapping, the plan and the memo. Step 4b, which saves the proposed book, isn't offered, and neither are the further analytics reads.